**Q: One of our members built their own Plugin and has apparently been sharing it around. Can I find out through the Claude API who they've shared it with?**

Yes, with the List Plugin Shares endpoint:

```
GET /v1/organizations/plugins/{plugin_id}/shares
```

It lists the shares that the owner of a member-owned Plugin has given, with the most recently granted first. A share can have one of three audiences: every member of the organization, an RBAC Group (a group of users in the Claude Enterprise tenant), or one member. The endpoint concerns member-owned Plugins. For an organization-owned Plugin, the installation settings are what say which members the Plugin is for.